**New to Zoom RTMS here. Why would I bother closing a stream myself? Can't I just wait until it ends?**

You can wait, but then the timing is out of your hands. The Zoom plugin in Anthropic's knowledge-work-plugins repository has an RTMS connection reference that recommends graceful stream closure when an app wants deterministic teardown, instead of waiting for a stop webhook to arrive or for a socket to fail. Graceful closure means your backend sends `STREAM_CLOSE_REQ` on the signaling WebSocket to ask for a clean shutdown, so your app starts the teardown itself at a point it chooses.